A new release's `CHANGELOG.md` gets checked before you upgrade self-hosted Claude Managed Agents. Look in it for changes to workload authorization grants (WAG), the beta feature in which your server signs a short-lived JWT for an agent and trades it at an authorization server. Pass whatever changes you find to the administrator of each authorization server.